**Stop reasons `refusal` and `schema_enforcement_failed`: what the client does**

`refusal` and `schema_enforcement_failed` both rule out tool execution when a response under Resumable Messages, a Claude Platform beta, arrives without an `available` resumption token.

- `refusal`: the response's tool calls must not be run.
- `schema_enforcement_failed`: a rare case, in which the client throws the response away and runs none of its tool calls.